`connection_id` (an `ocon_…` value) identifies the connection, the record tying a customer's Claude organization to their user profile in Linked billing (Claude Platform OAuth, beta). Moving the customer to another organization replaces it:

1. Unlink the customer. Skip this if they already unlinked your app on their Linked platforms page.
2. Send them to approve again, keeping the same user profile and scope, and have the person approve for the other organization.
3. Save the new `connection_id` over the earlier one, along with the new OAuth tokens if you use them.

The profile returns to **Linked**, now through the other organization.